The currency and locale rule of Anthropic's Small Business plugin governs what a skill emits for a real business. It does not govern what a reference file shows as an illustration. The plugin's reference files carry hundreds of illustrative figures written like `USD 1,240`, which are examples of shape and tone and may stay in USD. New examples may use any currency, and the rule calls a mix across the plugin "fine and mildly preferable."